**Converting a success result into an error result for Claude**

Start from the dict that a Python loop sends to the Claude API when a tool works:

```python
{"type": "tool_result", "tool_use_id": block.id, "content": json.dumps(result)}
```

When the tool raised an exception `exc`, the error text goes in `content` and one key is added:

```python
{"type": "tool_result", "tool_use_id": block.id, "content": str(exc), "is_error": True}
```

The block type and the ID matching stay as they were. Claude gets the message along with that extra key, the `is_error` flag, which is the sole thing distinguishing a failure from a success.